It is Sunday night, and a sales representative going through a divorce needs to know how the change affects his health benefits. HR is offline, and he would rather not put the question in an email. If his employer is a Newfront client, the benefit assistant is built for this. Newfront is an insurance platform, and its Claude-powered benefit assistant gives employees instant, 24/7 answers about coverage limits, eligible expenses and life event changes, with no waiting on HR emails or business hours. In Anthropic's case study, Newfront co-founder and CTO Gordon Wintrob said: "Whether it's questions about prescription sunglasses coverage or help during a divorce, the assistant handles sensitive inquiries privately and accurately."